**Lower price per call means a cheaper agent. True?**

Not necessarily. A model that costs less per call but needs more turns, or fails more often, is not cheaper. For that reason Anthropic's "A guide to the anatomy of effective commerce agents" (September 2, 2026) advises measuring cost per completed task instead of per model call. The guide also offers a tiebreaker for choosing between configurations. When the results are close, and the cost fits your per-task economics and your latency requirements, it recommends choosing intelligence. The authors' reasoning is that quality is what drives adoption and retention.